Which contracts have not yet been signed? That is one question a user can put to Claude through a document connector in the Claude Marketplace. The same listing suggests having Claude draft an NDA from templates the user already has, deliver a proposal to a client, or retrieve any document's complete audit trail. All four examples come from the entry for PandaDoc.